**Planning memo: which of our deployments can still carry a thinking budget**

To: platform team. Subject: scope of extended thinking next quarter.

Extended thinking exists to get reasoning out of an earlier Claude model on which adaptive thinking isn't available. The caller puts a `budget_tokens` value in every request, and Claude reasons against that number before starting its answer. The feature is deprecated.

**Policy.** New work uses adaptive thinking, including on any model that accepts both modes, and adjusts effort to control depth and cost. A budget is justified in two situations: the model rejects adaptive thinking, or existing code sets a budget and has not been migrated yet.

**Models on the Messages API.** Five IDs support extended thinking:

- `claude-mythos-preview`
- `claude-opus-4-5-20251101`
- `claude-haiku-4-5-20251001`
- `claude-opus-4-6` (deprecated)
- `claude-sonnet-4-6` (deprecated)

**Platforms.** Coverage is uneven. The Claude API offers all five. Amazon Bedrock and Microsoft Foundry (hosted on Azure) offer extended thinking on Claude Haiku 4.5 only. Amazon Bedrock (bedrock-runtime), Claude Platform on AWS, Claude Models on Google Cloud (both Anthropic managed and Google managed) and Microsoft Foundry (hosted on Anthropic) offer Claude Opus 4.5 and Claude Haiku 4.5, plus the two deprecated 4.6 models. Check the model and platform as a pair before scheduling a move.

**Managed Agents.** Projects built on Managed Agents are outside this list, because only the Messages API accepts a thinking budget. Those teams set effort on the agent's model. On Claude 4.5 models, Managed Agents turns on manual thinking itself with a fixed budget that can't be changed, and on newer models it uses adaptive thinking.